**Q: My impression is that AirOps is aimed at senior marketing people who want their brand to do well in AI search. Have I got that right?**

Yes. AirOps says on its Claude Marketplace listing that it "helps marketing leaders to win AI search through strategy, content systems, and multichannel execution." Marketing leaders are the named audience, and winning AI search is the named goal. AirOps credits three approaches: strategy, systems for content, and carrying out work across several channels. The product behind this claim is the AirOps AI Marketing Platform, which is powered by Claude and supported by a team of experts at AirOps.